**Q: I set `CLAUDE_CODE_PROCESS_WRAPPER`, but typing `claude` in my terminal doesn't run our launcher. Did I configure it wrong?**

That behavior is expected. The variable applies your corporate launcher to processes that Claude Code starts from its own binary. A session you start yourself in a terminal runs however you invoked it.

To cover those sessions, create a script named `claude` that runs your launcher with the real Claude Code binary, and put it in a directory that comes earlier on `PATH`. Don't replace the managed symlink to do this.

Using both approaches together is fine. The background service and its sessions start without a `PATH` lookup, so the two launchers don't stack there.